A chief of staff preparing a budget note wants to know what Anthropic says its own people gain from having Claude in their team chat.

Anthropic's August 28, 2026 post "How Anthropic employees use Claude Tag" covered three workflows built on Claude Tag, which lets people tag @Claude in a Slack thread like a colleague. The three were producing customer-ready collateral, consolidating Slack requests and issue reports, and marketing legal review. Anthropic said that each was saving its employees hours or days of work and enabling projects that would not have happened before.

Her note should attribute the claim to Anthropic and carry its caveat. The turnaround times in the post reflect individual employees' experiences with specific tasks, and results vary with the task, the tools connected and how Claude Tag is set up.